Whether a claude.ai project is in the new projects experience, where Claude runs the work in remote sessions, or not, one set of Compliance API endpoints returns it. A project groups related chats with its custom instructions, knowledge base content, and attached files or text documents. Claude Enterprise organizations holding a Compliance Access Key scoped to `read:compliance_user_data` can page through projects with List projects, open one with Get project details, enumerate what is attached with List project attachments, and read a text document with Get project document content.